**Q: A teammate lost the secret for one of our Claude API keys, but we still have its ID. Can I look the key up and get the secret back?**

You can look the key up, but the secret won't be in the response. Retrieve API Key, an Admin API endpoint, gives information about a single API key in your organization by its ID:

```
GET /v1/organizations/api_keys/{api_key_id}
```

It never returns the key's secret value. The endpoint requires an Admin API key and is intended for programmatic key management. To view or create their own API keys, users go to the API keys page in the Claude Console.